`onLiveTranscriptionMsgError` is the callback of `IClosedCaptionControllerEvent`, the caption event interface in the Zoom Meeting SDK for Windows, that is called when a translation error occurs. The captions guide in the partner-built Zoom plugin for Claude declares it with two arguments of type `ILiveTranscriptionLanguage*`, named `spokenLanguage` and `transcriptLanguage`, in that order.

```cpp
virtual void onLiveTranscriptionMsgError(
    ZOOMSDK::ILiveTranscriptionLanguage* spokenLanguage,
    ZOOMSDK::ILiveTranscriptionLanguage* transcriptLanguage
) override;
```